The terms for end-customer zero data retention (ZDR) are what a company accepts in order to offer ZDR to its own customers in promptable offerings built on Claude. The situation differs for a product whose users can't direct or prompt the model. A company with such a product should begin by checking whether it needs the terms. That is a question to settle first, and the lack of user prompting should not be taken as an automatic answer either way.